**An old architecture note of ours says "use Priority Tier for the checkout assistant." What was that meant to achieve, and can any account do it?**

The goal was most likely fewer failures under load. The Claude API prioritizes Priority Tier requests over all other requests, and that ordering helps minimize "server overloaded" errors, even during peak times. It reduces those errors rather than promising none. Not every account qualifies: Priority Tier is available only to organizations with an existing capacity commitment, and they can use it through the end date of their contract. New commitments are no longer sold, and service tiers are now legacy. So check whether your organization still has an active commitment before relying on that note.